Tool search, available for Claude 4.5 and later models on Claude Platform, typically shrinks the context spent on tool definitions by over 85 percent. It does so by loading only the 3–5 tools that Claude needs for a given request. The problem it targets is context bloat: in a typical multiserver setup combining GitHub, Slack, Sentry, Grafana, and Splunk, the definitions alone can take about 55k tokens before Claude has done any work.